**I archived all the workspaces attached to a user profile on Claude Platform. Anything to watch for on the final delete, and will the old ID disappear from those workspaces?**

Send `DELETE /v1/user_profiles/{id}` through a workspace that isn't archived, since an archived workspace no longer accepts requests. Should the API still return a `400`, read the message and follow it. It can give you a time to wait before you retry.

The old ID won't disappear. After the delete, each archived workspace continues to show the deleted ID in its `user_profile_id` field, and you can't clear that value.